At a library in Kraków, a developer has connected the catalogue to an AI application. Searches work, but titles and author names with Polish letters come back garbled. He traces the fault to his server, which writes its messages in the legacy character set that the old catalogue database uses.

The Model Context Protocol (MCP), revision 2026-07-28, leaves no choice of character set. MCP uses JSON-RPC to encode its messages, and those JSON-RPC messages MUST be UTF-8 encoded. The requirement covers MCP messages in general, so it holds whether his server speaks stdio or Streamable HTTP, the two standard transports.

His fix is to convert catalogue text from the legacy character set when reading it, then to write every outgoing JSON-RPC message as UTF-8 and decode incoming messages as UTF-8.